**Q: My agent on Opus 5.5 shows nothing between tool calls. I expected little progress notes. Where are they, and can I get them without exposing the reasoning?**

In an agent loop on the Claude API, the short progress updates that Opus 5.5 and Sonnet 5.5 write between tool calls arrive as thinking. The `display` field of the `thinking` setting defaults to `"omitted"`, which sends no thinking to the client, so your interface goes quiet while the agent works.

The `display` value `"updates"` does what you want: it keeps the reasoning hidden and returns those notes in readable form. It is in beta and requires the `thinking-display-updates-2026-08-18` header. The other value, `"summarized"`, streams a readable summary of the thinking itself.